**Confirming a toolset's actual approval behavior on Bedrock**

Whether an agent's tool calls need approval is something you can verify directly in the Claude Managed Agents beta on Amazon Bedrock. The response to a create or update request reports the policy assigned to each toolset. Agents built in the Amazon Bedrock console need the same check, since the console applies its own values. The field to inspect on each toolset is `default_config.permission_policy`, written `DefaultConfig.PermissionPolicy` in Go and C# and `defaultConfig.permissionPolicy` in PHP and Java.